**Q: How do I draw those flowing-line plots, and per-cell arrows, from veloVI velocities?**

The flowing lines are called streamlines. The veloVI reference in the scvi-tools skill (bio-research plugin, Anthropic's knowledge-work-plugins repository) first computes a velocity graph with scVelo, imported as `scv`, then plots streamlines and individual cell arrows on UMAP. All three calls pass `vkey="veloVI_velocity"`, the layer of the AnnData object `adata` that holds the veloVI velocities, and both plots use `basis="umap"`.

```python
scv.tl.velocity_graph(adata, vkey="veloVI_velocity")

scv.pl.velocity_embedding_stream(
    adata,
    basis="umap",
    vkey="veloVI_velocity",
    color="cell_type"
)

scv.pl.velocity_embedding(
    adata,
    basis="umap",
    vkey="veloVI_velocity",
    arrow_length=3,
    arrow_size=2,
    color="cell_type"
)
```

`velocity_embedding_stream` draws the streamlines, while `velocity_embedding` draws the arrows with `arrow_length=3` and `arrow_size=2`.